Instant feedback, idea generation and personalized learning were the benefits of generative AI that widened the early plans of one writing software team. Before recognizing that potential, the team had concentrated on a better user interface for writers, tackling frustrations such as cumbersome track changes. That product was Lex, the writing platform that Anthropic's case study describes as using Claude.